**Q: Shell one-liner to pull the YAML header out of a plugin's `.local.md` file?**

The plugin-settings skill in Anthropic's plugin-dev toolkit for Claude Code does it with `sed`:

```bash
FRONTMATTER=$(sed -n '/^---$/,/^---$/{ /^---$/d; p; }' "$FILE")
```

Here `$FILE` is the path of the settings file, for example `.claude/my-plugin.local.md`. The header is the file's frontmatter, the YAML block between two `---` markers. The command selects the lines from one marker to the next, deletes the marker lines themselves with `/^---$/d`, and prints what lies between them with `p`. The result is stored in `FRONTMATTER`, from which the skill then reads individual fields such as `enabled` or `strict_mode`.